Two questions drive verification of the Access Transparency transparency log, the beta event record that Anthropic serves through the Compliance API. The first is whether an event is in the log, which an inclusion proof answers. The second is whether the log still contains everything an earlier signed checkpoint covered, unchanged and in order, which a consistency proof answers. Anyone implementing these proofs, and the Merkle tree that they run over, will find the algorithms in RFC 9162, at https://www.rfc-editor.org/rfc/rfc9162.